**Q: Research Only Mode in the clinical-trial-protocol-skill: what happens, what do I get?**

Two steps run in Research Only Mode of the clinical-trial-protocol-skill from Anthropic's anthropics/healthcare repository. Step 0, Initialize Intervention, collects information about your device or drug. Step 1, Research Similar Protocols, then looks for three kinds of material: similar trials, FDA guidance and published protocols.

What you receive at the end is a comprehensive research summary, delivered as a formatted .md (markdown) artifact. The steps that write protocol sections are not part of this mode; they belong to the skill's other option, Full Protocol Mode.